**One error string for every bad `page` token?**

*I'm syncing roles, groups and projects from the Claude Compliance API. Do they all page the same way, and can my alerting match a single message for broken tokens?*

They share a mechanism but not a message. The opaque `page` token, used in place of `after_id` and `before_id`, covers these endpoints:

- organizations and users
- roles and role permissions
- groups and group members
- projects and project attachments
- local sessions, remote sessions and session messages

On all of them you pass along the previous response's `next_page` value unchanged. A malformed token returns a 400 `invalid_request_error`, and the message text is specific to the endpoint. Base your handling on the HTTP status code and `error.type`, since message strings might be reworded over time.